**InitParam and InitSDK in the Zoom Windows SDK**

`InitParam` holds the settings that are passed to `InitSDK` when the Zoom Windows SDK is initialized. In the example from the Zoom plugin for Claude, both `strWebDomain` and `strSupportUrl` are set to `L"https://zoom.us"`, `emLanguageID` is `LANGUAGE_English`, and the flags `enableLogByDefault` and `enableGenerateDump` are `true`. The example then checks that `InitSDK` returned `SDKERR_SUCCESS`.

```cpp
InitParam initParam;
initParam.strWebDomain = L"https://zoom.us";
initParam.strSupportUrl = L"https://zoom.us";
initParam.emLanguageID = LANGUAGE_English;
initParam.enableLogByDefault = true;
initParam.enableGenerateDump = true;

SDKError err = InitSDK(initParam);
```